Every ticker's share-price return in an S&P Global earnings preview is measured from the same starting day. Claude is told to look through the saved price history in `/tmp/earnings-preview/prices.csv`, identify the first date that all tickers have in common, and compute returns from there. The instruction covers four measures: year-to-date, 1-year, 30-day and 90-day returns. It belongs to Phase 6 of `earnings-preview-single`, a skill in the partner-built S&P Global plugin in Anthropic's financial-services GitHub repository.